**`ClaudeOrchestratorAbsent`**

`ClaudeOrchestratorAbsent` is the critical Prometheus alert that tells you the orchestrator itself is down in a Claude Code self-hosted environment (public beta, Team and Enterprise plans). It is for on-demand runners only and fires when no orchestrator in the namespace has been scraped for 5 minutes. Replace `claude-runners` with the orchestrator's namespace.

```yaml
- alert: ClaudeOrchestratorAbsent
  expr: absent(claude_code_self_hosted_orchestrator_connected{namespace="claude-runners"})
  for: 5m
  labels: {severity: critical}
```

If the orchestrator is down, no on-demand runner starts and sessions wait. Check the orchestrator workload first, and check its scrape target if the workload is running.